Data privacy is paramount for Headstart's enterprise clients in industries like healthcare and financial services. The software development company needs to work across whole codebases while keeping the level of security those clients require. Anthropic's customer case study on Headstart reports that the team meets both needs by using Claude's projects feature.